**Could Claude in Chrome buy something without asking me first?**

Anthropic says that Claude in Chrome, its browser extension, still asks before certain irreversible or costly actions, and it gives making a purchase and sharing personal data as examples. Those prompts sit alongside a separate check that reviews consequential actions against what you originally requested and blocks anything that doesn't match. The company is explicit about the limits of both measures. In its August 12, 2026 announcement it said that they meaningfully reduce the risk but cannot eliminate it. The chief risk it names is prompt injection, where instructions hidden in web content redirect Claude toward actions you never intended.